Rafael, an organization owner in Claude for Government, asked the admin portal's assistant about one member's seat and typed her email address. The reply showed the address correctly, so he concluded that Claude had received it.

Claude hadn't. In Ask Claude, the question panel of the Claude for Government admin portal, Claude isn't given email addresses. The service replaces each one with a stand-in, including any that the administrator types, and then shows the real address in the answer. Rafael sees the true address while Claude works with the substitute.

The replacement covers email addresses only. Other words that he types are sent as typed. If he writes the member's name, or spells an address out in words such as "dana at example dot gov", that text reaches Claude unchanged.